**First running result in the last message: final versus running follow-up**

A first running result is the initial result that marks an async tool call on the Claude API as still running. If it sits in the last `user` message after a Claude response was left out, the next step depends on the new result. A final result replaces the block alone and keeps the job ID or another identifier. A running result leaves the block as it is. That new output waits for the call's final result, or the application resends the request and delivers it as a late result after Claude's response.